**Q: My Zoom App has the authorization code. I send the client secret as a regular parameter when trading it for tokens, correct?**

Not in the request that the Zoom Apps SDK OAuth reference shows. That reference, in the partner-built Zoom plugin from Anthropic's knowledge-work-plugins repository, puts the client ID and secret in a Basic `Authorization` header, base64-encoded together:

```
POST https://zoom.us/oauth/token

Headers:
  Authorization: Basic base64(CLIENT_ID:CLIENT_SECRET)

Parameters:
  grant_type=authorization_code
  code=AUTH_CODE
  redirect_uri=YOUR_REDIRECT_URI
  code_verifier=PKCE_VERIFIER
```

The four parameters are the grant type, the code, your redirect URI and `code_verifier`, which is the PKCE (Proof Key for Code Exchange) verifier kept on your server.